**Finding out who approved or denied a spend limit increase**

Two kinds of actor can appear as the approver or denier of a spend limit increase request in the Claude API: an organization user, or a scoped Admin API key that acts for the organization. A user entry with a null `name` and `email_address` does not prove deletion, because those fields are also null when the account is unavailable. Only `deleted` being true indicates a deleted account. This information sits in the request's `resolved_by` field.